Each prospect on a ranked list comes with a reason to call, and those reasons are only specific when they draw on research into the market and competitors. Without that context they turn generic. For this reason the grow-pipeline skill, which belongs to Anthropic's small-business plugin, tells Claude that jumping past its market step to get to the list sooner is something not to do.